Some Claude Cowork users work where an admin controls plugins, and they may find that a plugin they want has not been made available yet. Customer feedback can still be synthesized into prioritized themes in that situation. The prompt asking Claude to cluster feedback and draft a Voice of Customer brief runs on its own, so adding the Product Management plugin is a step these users can skip.